**What makes a bid count as not matching the requested format in Claude for Manufacturing, and how are the gaps reported?**

The `supplier-quote-request` skill marks a bid `off_format` when any mandated field is missing or supplied in another shape. Every field the supplier did not supply is listed by name in `fields_missing`. Claude is told to build that list by checking each mandated field in turn, not by noticing what stands out. The fields are:

- unit price at each quantity break
- currency
- lead time for first article and for production, from a named event
- tooling price, or a statement that none is needed
- tooling ownership
- MOQ (minimum order quantity)
- validity
- quality clause acceptance